Claude Haiku 3 was deprecated, not yet retired, on February 19, 2026. That day Anthropic announced the deprecation of the model, whose ID is `claude-3-haiku-20240307`, and scheduled its retirement for April 20, 2026. The recommended migration target was Claude Haiku 4.5. The retirement took place on the scheduled day, after which all requests to the model returned an error.